**The "Invalid signature" response**

"Invalid signature" is the response body that the webhook endpoint in the partner-built Zoom plugin's meeting-events example (anthropics/knowledge-work-plugins) sends when a request's signature differs from the expected value. It goes out with HTTP status 401, after the server has logged the message `Invalid webhook signature`. Because the handler returns at that point, the event is not processed.

```javascript
if (!verifyWebhookSignature(req, WEBHOOK_SECRET)) {
  console.error('Invalid webhook signature');
  return res.status(401).send('Invalid signature');
}
```